**Connectors in a Claude Desktop SSH session**

*If Claude Code is running on my cloud VM over SSH, can it still use the connectors on my Claude account? And does that hold after I shut my laptop?*

Connectors from your Claude account do work in an SSH session, on one condition: Claude Desktop has to be connected to the remote machine.

That condition matters for your second question. The task itself can keep running on the VM after you close your laptop, go offline, or quit Desktop, but the connectors work while Desktop is connected. If the task depends on a connector, keep Claude Desktop connected to the VM while it runs.